A newly failing eval case does not automatically mean that the commerce agent regressed, since the case itself may describe behavior that has gone stale. The developer works out whether the change or the case is at fault, repairs that one, and records the answer in the commit. This handling of post-change failures is set out in commerce-evals, a skill of the commerce-builder plugin in anthropics/commerce-agents.